**Q: The Claude Enterprise Admin API shows a member's limit as "50000". Did somebody really give them fifty thousand dollars?**

No, for an organization billed in USD that value is 500.00 USD. Monetary values in the Claude Enterprise Admin API are strings in minor units of the organization's billing currency, which means cents for USD. Parse the string as a decimal and divide by 100 to display dollars, and avoid binary floating-point for large values.

`period_to_date_spend`, the usage credit a member has accrued since the start of the current period, uses the same minor-unit format. It may include a fractional part, such as `"41280.125"`, so integer-only parsing won't handle it. The API is in public beta for Enterprise organizations with usage credits enabled.